**Four default intakes compared: immigration, housing, family and consumer**

Step 2 of the `/legal-clinic:client-intake` skill, in the legal-clinic plugin of Anthropic's anthropics/claude-for-legal repository, uses the clinic's own template from the plugin's CLAUDE.md configuration file. Four default lists apply only if no template is provided.

**Opening questions.** Immigration begins with current status and how the client entered. Housing begins with the type of housing: private, subsidized or public. Family begins with the relationship and what is at issue, whether custody, support, divorce or protection. Consumer begins with the type of debt or dispute.

**Middle questions.** The immigration list covers prior applications, removals and encounters with ICE/CBP (the immigration and border enforcement agencies), country conditions relevant to any asylum or withholding claim, family members and their statuses, and criminal history. The housing list asks what happened (notice received, lockout, conditions problem, deposit dispute), then lease terms, payment history and habitability, including repairs requested, the landlord's response and documentation. The family list covers the children's ages and current arrangement, safety and existing court orders. The consumer list asks who is contacting the client and how, which matters for the FDCPA (Fair Debt Collection Practices Act), then documentation such as contracts, statements and collection letters, and whether anything has been filed against the client.

**Handling cautions.** Two items carry one. Criminal history is marked sensitive, with an instruction to explain why it is asked. Family safety questions about violence, threats or fear are to be handled carefully and point to the cross-area flags.

**Timeline urgency.** Every list ends here:

| Area | Urgency items |
|---|---|
| Immigration | Pending hearings, deadlines, NTAs (notices to appear) |
| Housing | Notice date, court date if any |
| Family | Scheduled hearings |
| Consumer | Answer deadlines, garnishment, judgment |